To find out why the Zoom Video SDK will not initialize in a Flutter app, a developer can capture the exception and record what it carries. The exception to catch from `initSdk` is `PlatformException`, and its `code`, `message` and `details` should all be logged. A configuration check goes with this: `InitConfig` should contain `domain: "zoom.us"`. Both steps come from the "SDK initialization fails" entry in the Flutter troubleshooting guide of the partner-built Zoom plugin for Claude.